**Q: We rely on a `*` allowed domain in Claude Tag for lots of sites, so I can't drop it, but it's making requests skip our federated connection and go out tokenless. Can both coexist?**

They can. An allowed domain entry, which attaches no credential, is used instead of a federated connection when it applies at a narrower scope, or at the same scope and was added first. Remove both conditions:

1. Apply the connection's bundle at the entry's scope or a narrower one. A bundle that reaches a channel through a channel rule counts as applied at the channel.
2. Remove the `*` entry and add it again with the same settings, so that the connection is the older of the two.

The same steps work for any entry that covers other hosts as well as the connection's.